# The `BetaSpendLimit` object

The Claude API's beta organization endpoints represent a spend limit as a `BetaSpendLimit` object. Each one describes a ceiling on metered spend, configured for a single scope and a single period. An HTTP 200 reply from the Get Spend Limit endpoint carries such an object, and an example looks like this:

```json
{
  "id": "id",
  "amount": "50000",
  "auto_raise": {
    "expires_at": "2019-12-27T18:11:19.117Z",
    "reverts_to": {
      "amount": "50000",
      "type": "amount"
    },
    "spend_limit_increase_request_id": "spend_limit_increase_request_id"
  },
  "created_at": "2019-12-27T18:11:19.117Z",
  "currency": "USD",
  "is_enabled": true,
  "period": "daily",
  "scope": {
    "type": "user",
    "user_id": "user_01WxYzAbCdEfGhJkMnPqRsTu"
  },
  "type": "spend_limit",
  "updated_at": "2019-12-27T18:11:19.117Z"
}
```

Ten top-level fields appear: `id`, `amount`, `auto_raise`, `created_at`, `currency`, `is_enabled`, `period`, `scope`, `type` and `updated_at`. The top-level `type` holds the value `"spend_limit"`.

The cap itself shows up in `amount`, which is written as the string `"50000"` and not as a JSON number. Beside it are `currency` with `"USD"`, `period` with `"daily"`, and `is_enabled`, a boolean that is `true` here.

Two fields are nested objects. The `scope` object has its own `type`; in this user-scoped limit it is `"user"`, paired with a `user_id` of `"user_01WxYzAbCdEfGhJkMnPqRsTu"`. The `auto_raise` object groups three members: the timestamp `expires_at`, the object `reverts_to`, and `spend_limit_increase_request_id`. Inside `reverts_to`, the `amount` is again a string, and `type` is `"amount"`.

The name `type` therefore occurs three times in this example with three different values: `"spend_limit"` at the top level, `"user"` in `scope`, and `"amount"` in `auto_raise.reverts_to`.